**"Reconnect extension" in the `/chrome` menu**

"Reconnect extension" is an option in the menu that Claude Code opens with the `/chrome` command. It re-establishes the connection between Claude Code and the Claude in Chrome browser extension. Use it when browser tools stop working after a period of inactivity in a long session:

```text
/chrome
```

Then select "Reconnect extension". Before Claude Code v2.1.290, this option didn't restart a failed connection, so an earlier version may need updating if the tools don't return.